**Do my included Claude API credits vanish when I cancel?**

*We're partway through a project that runs on the monthly API credits from our Claude Team plan. If the plan is cancelled or refunded, do the credits we already hold disappear on the spot?*

They don't. When you cancel or get a refund for a Claude Max, Ultra, or Team plan, new monthly API credits stop, but the monthly credits you already have stay usable until they expire. These included credits expire at the end of each billing cycle, so that is your window for spending what remains. Any leftover amount can't be refunded, because monthly API credits are included with the plan and aren't purchased.